To let Claude work with the software and information a team already relies on, such as its email, calendar or design files, the team needs a connection between Claude and those systems. The Claude Marketplace calls such a connection a plugin. The marketplace sums up what plugins are for in one line: "Connect your apps, data and tools to Claude."